Over six years, Professor Nakamura has saved hundreds of papers to Google Drive. Starting a new literature review with Claude, she dreads dragging files into the chat one by one just so Claude knows what she has already covered.

The Google Drive integration removes that step. When she connects it, Claude can search her existing collection, identify the papers she has already read, and organize new findings alongside her current library, with no manual uploading required. It pairs well with the PubMed connection used in Claude's literature review workflow: PubMed lets Claude search the full database for new papers, and Google Drive gives Claude access to the collection she has built. With both connected, she can ask for relevant recent papers and have them arranged next to what she owns.